The Campaign Monitor plugin for Claude has a capability aimed at agencies: they can ask across every client account they manage in one question. Campaign Monitor is a marketing platform for creating, sending and measuring campaigns, and its plugin lets connected users check performance, understand their audience and draft campaigns in plain language through Claude.